Alma, an AI nutrition coach listed in the Claude marketplace, provides five tools when connected to Claude. The listing names them as follows:

```
get_user_profile
get_meal_data
get_alma_score_data
get_goals
get_weight_history
```

Every one of the five names begins with `get_`. Their names refer to the user profile, meal data, Alma Score data, goals and weight history.